**Splitting the monthly bill by product**

Rafael in finance operations pulls his organization's Claude spending into a spreadsheet with a PHP script. He is asked what the meetings and science products cost on their own, and whether labels placed on conversations can appear in the figures.

The usage and cost reports cover this, given a recent enough Anthropic PHP SDK. Version 1.21.0 (2026-12-14) added chat and session tags to those reports and added Claude Meetings to their product filter. Version 1.23.0 (2026-12-18) added Claude Science to the same product filter.

With 1.21.0, Rafael has the tags and can filter by Claude Meetings. Filtering by Claude Science takes 1.23.0 or later, so he upgrades to that version and runs the usage and cost reports once per product.